**Where a `repo/` classifier runs in Claude Approvals**

A `repo/` classifier is a custom classifier that you define in `.claude/classifiers/<name>/` to answer a question about a pull request for Claude Approvals. Each of its runs is a Claude Code cloud session hosted on Anthropic's infrastructure. This matters for organizations that require self-hosted compute: there, a rule's condition reads `error` in place of the answer that the run would have given. Claude Approvals is in public beta for organizations on Team and Enterprise plans.